**Q: Is balanceFactor in a TRES sub-transaction some kind of exchange rate for converting to dollars?**

It is not a rate. In a TRES Finance sub-transaction, which records an individual token movement inside a transaction, `balanceFactor` gives the direction of the movement. A value of `1` means an inflow, and a value of `-1` means an outflow. The USD equivalent sits in a separate field, `fiatValue`, and the quantity moved is in `amount`. The `tres-tx-story` skill in the TRES Finance plugin for Claude Code extracts `balanceFactor` from each entry in a transaction's `children[]` list along with those two fields.